**Q: A colleague told me that the Claude platform's beta Messages API has its own endpoint just for counting tokens, separate from the one that generates replies. Is that right?**

Your colleague is correct. The beta Messages API has an endpoint called Count tokens in a Message, and its job is to count the number of tokens in a Message:

```
POST /v1/messages/count_tokens
```

It is distinct from Create a Message, `POST /v1/messages`, which takes a structured list of input messages and has the model generate the next message in the conversation. Both endpoints use the `POST` method, and the token-counting path adds `/count_tokens` to the end of `/v1/messages`.